**I've always used -32001 and its neighbors for custom server errors, since JSON-RPC leaves that range to implementers. Can I keep doing that in a new MCP server?**

You should stop. Model Context Protocol (MCP) specification version 2026-07-28 labels `-32000` to `-32019` as legacy, because implementations allocated codes there before the current policy existed. New codes MUST NOT be allocated in this sub-range, and new implementations SHOULD NOT use its codes at all.

Receivers also MUST NOT assume any specific meaning for these codes, so a client can't rely on what your `-32001` signifies. The exception is `-32002`, which meant resource not found in 2025-11-25 and earlier. Clients SHOULD still accept it from older servers, but 2026-07-28 implementations MUST NOT emit it.

Your custom codes SHOULD lie outside `-32768` to `-32000`.